Indirect prompt injection is the form of prompt injection that Anthropic's guide "Zero Trust for AI Agents" calls the more insidious threat. Attackers embed malicious instructions in external data that agents process, such as web pages or emails. The user never sees the malicious payload, and the agent executes it as if it were a legitimate request. The guide cites Microsoft Research as confirming that LLMs cannot reliably distinguish between informational context and actionable instructions.